# Worked example: building a directory listing for the memory tool

An application runs its own handler for Claude's memory tool, where Claude requests file operations under `/memories` and the application executes them. Its store currently holds these items:

- `/memories/roadmap.txt`
- `/memories/wireframe.png`
- `/memories/.cache`
- `/memories/node_modules/`

Claude sends `{"command": "view", "path": "/memories"}`. The recommended reply is assembled in four steps.

**Step 1: header.** Start with "Here're the files and directories up to 2 levels deep in /memories, excluding hidden items and node_modules:".

**Step 2: filter.** Drop `.cache`, since names beginning with `.` are hidden, and drop `node_modules`. Anything deeper than 2 levels would also be left out.

**Step 3: the directory's own line.** Write its size, a tab character, and its path.

**Step 4: one line per entry.** Use the same size-tab-path shape, with human-readable sizes such as `5.5K` or `1.2M`.

The `content` of the `tool_result` becomes:

```json
"Here're the files and directories up to 2 levels deep in /memories, excluding hidden items and node_modules:\n1.2M\t/memories\n5.5K\t/memories/roadmap.txt\n1.2M\t/memories/wireframe.png"
```

The listing now shows an image, and a `view` on `/memories/wireframe.png` is a request the handler should anticipate. Claude's tool description states that `view` displays `.jpg`, `.jpeg`, and `.png` files.

The same procedure applies on the first day, when the store is empty. Step 4 produces no lines, and the reply is not an error. `BetaLocalFilesystemMemoryTool`, the ready-made filesystem handler in the Python and TypeScript SDKs, behaves this way: it creates the root in advance and returns the header with a single line for the empty directory.